Noor, a freelance developer, often leaves a long Claude Code debugging conversation open while she takes client calls. She comes back to find it compacted, when she wanted it left as it was. She would also like the plans that Claude writes to land in a folder she picks.

`idleCompaction` addresses the first wish. This setting can stop Claude Code from compacting a long conversation that the user has stepped away from.

`plansDirectory` addresses the second. It chooses where plan mode writes its plan files.

Both keys are accepted in any Claude Code settings file: user at `~/.claude/settings.json`, project at `.claude/settings.json`, local at `.claude/settings.local.json`, or managed settings from an organization. Noor sets `idleCompaction` in her user file because it reflects how she works, and `plansDirectory` in each client's project file.